Arm 2 measures an integration as it stands, history edits included. Within the three-arm protocol for Claude API preserved thinking, available on models such as Claude Fable 5.1 and Opus 5.5+, this arm makes no change to the harness that assembles requests. It sets `drop_block`, so that reasoning after an edit point is lost instead of the request failing, and it does so in the eval runner's configuration, never in production code. While the eval runs, `input_transformations` is saved from each response, since its entries identify the dropped `thinking` blocks.